**If Westlaw turns up nothing on a point, I assume the brief-section-drafter skill just has Claude fill in a case from memory or the web. Right?**

No. The skill, in the litigation-legal plugin of Anthropic's claude-for-legal repository, has a rule called "No silent supplement." When the configured legal research tool (Westlaw, CourtListener, Trellis, Descrybe, or a firm platform) returns few or no results for an authority the draft needs, Claude is told to report what was found and stop. It must not fill the gap from web search or model knowledge without asking first. The stated reason is about who makes the call: a partner decides whether lower-confidence sources are acceptable, and the skill does not make that decision for them.